The Dropbox plugin for Claude includes search across a user's Dropbox files and folders. A search can go by name, by keyword, by type, or by location. Beyond finding items, the plugin can browse the metadata of both folders and files. A request such as "Find the Q4 planning deck in Dropbox." is one example the plugin's marketplace listing offers for this kind of lookup.